**The `INVALID_JSON` wrapper**

`INVALID_JSON` is the single key of a JSON object that wraps unparseable tool input before a client returns it to Claude. It is used with fine-grained tool streaming in the Claude Messages API, where tool input is streamed unvalidated. A `tool_result` block's `content` is not required to be JSON, but the wrapper has two benefits: it makes it unambiguous to Claude that invalid JSON was received, and it preserves the original input for debugging.

```json
{
  "INVALID_JSON": "<the unparseable input you received>"
}
```